Single-turn evals (evaluations) miss most of what goes wrong in an AI agent, Anthropic says, and one of its webinars explains why and what should be measured in their place. The same session teaches viewers to assemble a first eval set out of real production failures and to judge quickly whether a new model release deserves adoption in their product. That webinar is "Evals for AI Agents: How Product Builders Get the Most Out of Every New Model".